Seventy publishers appear in the site list of a sheet music finder. Some entries point at a catalog folder such as `example.com/scores`, and two contain umlauts. The team plans to reuse this list, written for Messages API domain filtering, in a managed agent.

Claude Managed Agents (beta, header `managed-agents-2026-04-01`) uses the same `allowed_domains` and `blocked_domains` fields but is stricter in three ways:

- **Size:** a list holds at most 64 domains, so at least six entries must go. A bare domain also covers its subdomains, which can merge some entries.
- **Paths:** a `web_fetch` domain can't include one, so write `example.com`. A `web_search` domain may carry a path, though plain hostnames are preferred.
- **Characters:** every domain must be ASCII, so use the `xn--` (Punycode) form. The Messages API accepts Unicode entries but recommends against them.

Violations return a 400 `invalid_request_error`.